Jan 22, 2027 is the retirement date on the Claude API for the model called as `claude-opus-4-5` or `claude-opus-4-5-20251101`, which is Claude Opus 4.5. A second deprecated ID, `claude-mythos-preview`, has no announced date and no alias; it identifies Claude Mythos Preview. Anthropic's schedule does not govern Amazon Bedrock or Claude Models on Google Cloud (Google managed), which choose their own timing.